**Support chat, annotated: "Who controls what this app can spend?"**

The customer below linked her company's Claude organization to a vendor's app with Linked billing, a beta feature of Claude Platform OAuth. A spend cap is the monthly US dollar limit on what the app can bill that customer.

**Customer:** I clicked **Continue without a limit** and confirmed. Can your app now spend anything?

**Agent:** That button only means that no new cap was saved. If you saved a cap for our app earlier, it's still in force. If not, your default cap applies.

*Note: this holds for a live app. Until an app is live, other cap rules apply.*

**Customer:** The box was blank, so I didn't know what to type.

**Agent:** It starts empty and takes whole US dollars. A typical case is an Admin approving the app with $200 USD a month. You can set or change the cap, or unlink us, at https://platform.claude.com/keys/linked-platforms.

**Customer:** Whose prices am I paying?

**Agent:** Your organization pays for this usage at its own rates. That was on the **How it works** screen, where you clicked **Continue**.

**Customer:** Will anyone warn us before the cap runs out?

**Agent:** Anthropic emails your Admin and Billing members when spend reaches 80 percent of the cap, which is $160 on a $200 cap. The same people are emailed when the connection is made and when you unlink the app.

*Note: these emails come from Anthropic, so agents should describe them as Anthropic's messages.*